The Admin API can sign a member out of Claude everywhere. This capability applies to Claude Enterprise (claude.ai) organizations, was added on November 5, 2026, and is in beta, so the request needs a beta header. Signing a member out does not change membership: the person stays in the organization and is able to sign in again afterward.